Verity by Codacy, a plugin in the Claude marketplace, includes six components: `analyze`, `feedback`, `init`, `insights`, `learn` and `memory`. `analyze` runs an independent AI review of the current change, `feedback` sends the user's comments to the Verity team, and `init` sets Verity up in a project. `insights` reports project quality metrics, `learn` manages accumulated project knowledge, and `memory` works with the project knowledge graph.